Testing whether a Model Context Protocol (MCP) server starts and exposes its tools takes no Anthropic credentials when you use the Python client from the 2026-07-28 MCP client tutorial. The client opens the connection and prints the tool names before it looks for a key. Querying those tools with Claude is a different matter: the interactive chat loop never begins if the key is missing. The environment variable that `main()` looks up at that point is `ANTHROPIC_API_KEY`.

```bash
export ANTHROPIC_API_KEY=your-api-key-here
```